A public aquarium's tank-maintenance assistant sends everything through a small gateway that drops any event whose type doesn't start with `user.`. The rule worked until a developer tried to give the agent a standing note about a closed exhibit, and the gateway discarded it.

An application can send six event types to a Claude Managed Agents session through `POST /v1/sessions/{id}/events`, and only five have that prefix:

- `user.message` sends a user message.
- `user.interrupt` interrupts a running agent.
- `user.tool_confirmation` approves or denies a paused tool call.
- `user.custom_tool_result` returns a custom tool's result.
- `user.define_outcome` starts a rubric-graded iterate loop.

The sixth is `system.message`, which appends privileged system-level context for the current turn and all later ones. It works only when the agent's primary model supports it; Claude Sonnet 5, for example, does not. An allowlist of all six names fixes the gateway.